`type`, `default_config` and `configs` make up the Claude Managed Agents built-in toolset `agent_toolset_20260401`, and only `type` is required. The optional `default_config` holds `enabled` and `permission_policy` and is applied to every tool. The optional `configs` array overrides that baseline for tools named one by one. Below, `bash` waits for approval, the web tools are off, and the remaining tools follow `auto`.

```json
{
  "type": "agent_toolset_20260401",
  "default_config": { "enabled": true, "permission_policy": { "type": "auto" } },
  "configs": [
    { "name": "bash", "permission_policy": { "type": "always_ask" } },
    { "name": "web_fetch", "enabled": false },
    { "name": "web_search", "enabled": false }
  ]
}
```